**Planning experiments on a Claude API product without distorting the prompt cache**

An experiment that reassigns a variant on each request keeps changing the prefix that prompt caching matches. The cost depends on the variable, because the cache has three tiers: tools, system and messages.

*Model or tool set.* Switching models, or adding, removing or reordering top-level tool definitions, rebuilds all three tiers. No other change does that on every Claude model.

*System prompt wording, `speed`, web search or citations.* Each keeps the tools cache and drops the system and messages caches.

*`thinking` or top-level `effort`.* The messages cache always goes, and the tools and system caches go too on models that render the thinking configuration ahead of them. Pin these settings per route, one route per variant.

When a variant must begin mid-conversation, three variables have a cache-preserving form: the change moves out of the top-level request into a system message inside `messages[]`, after the cached prefix. Their availability is gated separately.

- **Tools:** `tool_addition` / `tool_removal` blocks, on supporting models (not Claude Sonnet 5), behind `mid-conversation-tool-changes-2026-07-01` or `inline-tools-2026-09-15`.
- **System prompt:** a `{"role": "system", "content": "..."}` message, on supporting models, with no beta header.
- **Effort:** the message below, behind `mid-conversation-output-config-2026-07-01`, on Claude Fable 5.2 and 5.1, Claude Mythos 5.2 and 5.1, Claude Opus 5.6, 5.5 and 5, Claude Sonnet 5.6 and 5.5, and Claude Haiku 5.5 (thinking on only).

```json
{"role": "system", "content": [], "output_config": {"effort": ...}}
```

Claude Opus 4.8 shows why each form needs its own check: it supports the tool and system-prompt forms but not the `effort` one.